"Who actually ends up with it?" asks Hana, an IT lead at a university press on a Claude Enterprise plan, as she compares ways to hand out the press's in-house plugin.

The answer depends on whether the rollout follows accounts or machines. With organization settings on claude.ai, the plugin goes to members on their claude.ai account. They have it in chat, in Cowork, and in any Claude Code session that syncs from that account. With Claude Code managed settings, the recipient is Claude Code on each machine to which the settings are delivered.

For Hana's editors, who sign in to claude.ai and use chat and Cowork, organization settings is the fit. For the developers' laptops whose Claude Code sessions don't sync from a claude.ai account, managed settings delivers the plugin. Both routes apply to Team and Enterprise plans.